A freelance developer, Tomás, works for two clients. One has a Claude Enterprise organization and the other builds on Claude Platform through the Claude Console. He wrote a script that pushes plugin updates for the first client and hoped to reuse it for the second.

That reuse won't work. The Plugins API, including Create Plugin Version (`POST /v1/organizations/plugins/{plugin_id}/versions`), is offered to Claude Enterprise organizations only. Claude Platform (Claude Console) organizations have no access to it. Organizations with HIPAA readiness enabled are also excluded.

Before promising automated plugin uploads to anyone, Tomás should confirm two things: that the organization is on Claude Enterprise, and that HIPAA readiness is not turned on for it. His script applies to the first client as long as that second condition holds.